**`mcp_toolset` (`BetaMCPToolset`)**

`BetaMCPToolset`, written with `type: "mcp_toolset"`, is a tool definition in the Claude beta Messages API that configures a group of tools from one MCP (Model Context Protocol) server. Its required `mcp_server_name` string, 1 to 255 characters long, identifies the server. The toolset controls enabled status and `defer_loading` for all of the server's tools at once, and it optionally allows overrides for individual tools.

```json
{"type": "mcp_toolset", "mcp_server_name": "inventory"}
```